In a Java document-signing app, a startup routine logs "no key configured" whenever the backend's key is null. After moving to v3 of the Anthropic Java SDK (Claude API version `2026-10-21`), the assignment to a `String` variable stops compiling.

`apiKey()` and `authToken()` on `AnthropicBackend` now return `Optional<String>`. In v2 each returned a `String` that was `null` when no credential of that kind existed. `apiKey()` on `AwsBackend` and `BedrockMantleBackend` already returned an `Optional`.

```java
// v2
String apiKey = backend.apiKey();
if (apiKey != null) {}

// v3
Optional<String> apiKey = backend.apiKey();
if (apiKey.isPresent()) {}
```

The same rewrite applies to `apiKey()` and `awsCredentialsProvider()` on `BedrockBackend`, `filename()` and `mimeType()` on `McpResourceFile`, `detail()` on `CredentialSource`, and `body()` on `HttpRequest`. Each previously returned the value itself or `null`.